**Questions and answers: compliance checks in the Claude Code Security Reviewer Action**

*Can the action check for more than its built-in vulnerability types?*
Yes. The Claude Code Security Reviewer, the GitHub Action at `anthropics/claude-code-security-review`, supports custom security scan instructions. Its `custom-security-scan-instructions` input extends the set of categories that Claude checks during the security audit with ones specific to an organization.

*What does a compliance category look like?*
The documentation's compliance-focused example is named GDPR Compliance and lists three things to look for:

```
**GDPR Compliance:**
- Personal data processing without consent mechanisms
- Missing data retention limits
- Lack of data portability APIs
```

*Are custom categories rated on a separate scale?*
No. The HIGH/MEDIUM/LOW severity guidelines that govern the default categories also govern any category supplied through the input.

*Where is a fuller example?*
The custom scan instructions document in the repository refers readers to `examples/organization-specific-scan-instructions.txt`. That set of instructions customizes Claude Code to look for industry-specific security weaknesses. Its topics include compliance checks for GDPR, HIPAA and PCI DSS, financial services security, and issues specific to e-commerce.

*Is this action the recommended one?*
The repository's README recommends the Claude Security plugin's GitHub Action instead of this action.